**Designing our incident automation for Claude Enterprise. I have a single step called "elevate responder" and assumed one API call covers it. What am I missing?**

That step can hide two independent changes. More spend comes from the Spend Limits API, where `POST /v1/organizations/spend_limits` raises the member's cap. Broader access, if your responders need it, comes from group membership: pre-provision an incident-responders group whose custom role grants that access, and add the member for the duration of the incident. In the Python SDK those are `client.beta.organization.spend_limits.set(...)` and `client.beta.organization.rbac_groups.members.add(...)`. The group step is only for cases where extra access is needed. When you do both, roll both back once your incident system marks the incident closed.